# Choosing an Authentication Method for a Plugin's MCP Server

The authentication reference in the mcp-integration skill of the plugin-dev toolkit (repository anthropics/claude-plugins-official) covers automatic OAuth, tokens sent in headers, environment variables for stdio servers, and headers generated by a script. Its advice to Claude Code plugin authors is to match the method to the use case and security requirements. These questions narrow the choice for a Model Context Protocol (MCP) server. All URLs are placeholders.

**Is it an SSE or HTTP server that supports OAuth?** Add no auth configuration, since Claude Code handles the flow. The entry `{"service": {"type": "sse", "url": "https://mcp.example.com/sse"}}` is complete.

**Is it an HTTP or WebSocket server that expects a token?** Bearer tokens are the most common form for these servers. The header refers to an environment variable, which the user sets with `export API_TOKEN="your-secret-token-here"`.

```json
"headers": {
  "Authorization": "Bearer ${API_TOKEN}"
}
```

**Is it a stdio server?** Credentials go through the `env` object, next to `command` and `args`, and the user defines the variables in their shell.

```json
"env": {
  "DATABASE_URL": "${DATABASE_URL}",
  "DB_USER": "${DB_USER}",
  "DB_PASSWORD": "${DB_PASSWORD}"
}
```

**Does the token change or expire?** Point the `headersHelper` field at a script that fetches a fresh token and prints the headers as a JSON object.

```json
"headersHelper": "${CLAUDE_PLUGIN_ROOT}/scripts/get-headers.sh"
```